**Choosing a first model for an overnight coding agent**

The two founders of a brewery-inventory startup want an agent that works through their bug backlog while they sleep. They have spent a week debating which model to try and have written no code.

Claude Opus 5.6 settles the question. It is the model to start with for most workloads on Claude Platform, and it is built for long-running agentic coding and knowledge work, which describes a backlog agent well. On the Claude API, the model ID is:

```text
claude-opus-5-6
```

The founders also worry about building on something that is about to disappear. Claude Opus 5.6 was released on December 21, 2026, its status is Active (latest), and its retirement date is set at no sooner than December 21, 2027. That date is an earliest bound, so the model may stay available past it.